PHP code that sees only part of an Anthropic organization's member list may be reading a single page of the Claude Admin API response, which is what `->getItems()` provides. Covering all members requires the PHP SDK's auto-paging method, present from version 0.55.0 on. That method is `->pagingEachItem()`, called on the result of the `users->list` request:

```php
$client->beta->organization->users->list(limit: 10)->pagingEachItem()
```